**Q: A colleague told me the easiest first thing to try with the commercial-legal plugin is an NDA. Is that what the plugin itself recommends?**

Yes. The `cold-start-interview` skill, which runs setup for the commercial-legal plugin in Anthropic's claude-for-legal repository, has Claude close its list of capabilities with a suggestion: triage an inbound NDA you're sitting on. The script calls it "a 2-minute feel-out of how the playbook reads", the playbook being the set of contract positions captured during the interview. NDA triage runs through `/commercial-legal:review`. The script also gives an alternative in the same breath: "Or tell me what's on your plate and I'll pick." You can describe your current work and have Claude choose the first task from it.